Aisha is writing the parser for a reporting tool at a university and needs to know what comes back when she asks for a Claude project's labels, so that she can define her data model before running anything.

Get Project Tags in the Claude Admin API (`GET /v1/organizations/apps/projects/{claude_project_id}/tags`, in beta for eligible Claude Enterprise organizations) returns a `BetaProjectTags` object. A `200` response looks like this:

```json
{
  "claude_project_id": "claude_project_id",
  "tags": {
    "foo": "string"
  },
  "type": "project_tags"
}
```

Her model needs three fields. `type` is the object type and is always `project_tags`. `claude_project_id` is the project's ID, which she should keep as an opaque string and not parse. `tags` is a map of strings that holds the project's tags.